**I inherited a Claude moderation service that's already in production. What recurring maintenance should I schedule?**

Schedule two jobs. The first is analyzing moderated content: keep track of which types of content your Claude moderation system flags, so that you can identify trends and areas for improvement. The second is ongoing evaluation: regularly assess performance with metrics such as precision (the share of flagged messages that deserved a flag) and recall (the share of violating messages that were caught). Anthropic recommends using this data to iteratively refine three things: your moderation prompts, your keywords and your assessment criteria. Repeat the measurement on a regular basis rather than treating it as a one-time launch check.